An inventory agent on the Claude API that needs forty product records, and has a tool that takes one ID, may need many model calls to collect them. Give it a tool that accepts a list of IDs, or raise the page size of a listing tool, and the same heavy task needs fewer trips to the model. This latency lever is called returning more per call. Larger results also add input tokens and enlarge the context, so pick a size that balances those against the calls saved.